An operations engineer for a bike-share service likes trying prompts from the command line before adding them to the support bot. Her bot uses US routing on Amazon Bedrock, and she is tired of pasting long signed HTTP requests for every experiment.

The `ant` CLI sends the same kind of call in a few lines. She names the AWS region in the `ANTHROPIC_BEDROCK_REGION` environment variable and passes a regionally prefixed model ID to `ant messages create`:

```bash
ANTHROPIC_BEDROCK_REGION=us-west-2 ant messages create \
  --model us.anthropic.claude-opus-5-6 \
  --max-tokens 1024 \
  --message '{role: user, content: "Hello, world"}'
```

This calls Claude Opus 5.6 on Bedrock's `bedrock-runtime` endpoint. The `us.` prefix picks the US regional endpoint (CRIS), which routes traffic through that geography, and `us-west-2` is a region the prefix covers. The `--max-tokens` flag sets the token limit, and `--message` supplies the role and content of her prompt.